**Q: What is the bare minimum I have to put in an MCP request's `_meta`?**

Two keys: `"io.modelcontextprotocol/protocolVersion"` and `"io.modelcontextprotocol/clientCapabilities"`. Both are required by `RequestMetaObject`, the type of a request's `_meta` field in the Model Context Protocol (MCP) 2026-07-28 schema. It extends `MetaObject`, so the general key naming rules apply to it too.

```ts
interface RequestMetaObject {
  progressToken?: ProgressToken;
  "io.modelcontextprotocol/protocolVersion": string;
  "io.modelcontextprotocol/clientInfo"?: Implementation;
  "io.modelcontextprotocol/clientCapabilities": ClientCapabilities;
  "io.modelcontextprotocol/logLevel"?: LoggingLevel;
  [key: string]: unknown;
}
```

The other three named keys are optional: `progressToken`, `"io.modelcontextprotocol/clientInfo"` and `"io.modelcontextprotocol/logLevel"`. Although `clientInfo` is optional in the type, clients SHOULD send it on every request unless configured otherwise. The `logLevel` key is deprecated as of 2026-07-28 (SEP-2577) and stays in the specification for at least twelve months.